**Troubleshooting: a subagent's web calls all fail with `url_not_allowed`**

*Applies to:* Claude Managed Agents (beta) multiagent sessions, in which a coordinator agent spawns subagents from its roster.

**Symptom.** A research subagent still has `web_search` or `web_fetch` available, yet each call returns `url_not_allowed`.

**Likely cause.** The subagent's `allowed_domains` list has no domain in common with the coordinator's. Disjoint allow-lists do not remove the tool; they leave it in place with nothing it can reach.

**How the restriction is computed.** Three sets of lists bind a roster agent's web calls together:

- the agent's own `allowed_domains` and `blocked_domains`;
- the lists of every agent that called it;
- the coordinator's current lists.

Allow-lists combine by intersection, and block-lists combine by union. Each layer can narrow access, and none can widen it. Suppose the coordinator allows `a.example` and `b.example` while the subagent allows only `c.example`. The intersection is empty, so every request is refused.

**Fix.** Make the roster agent's allow-list a subset of the coordinator's. In the example, either point the subagent at `a.example`, or add `c.example` to the coordinator's allow-list. Then check the block-lists, since a domain blocked at any layer is blocked for the subagent.

**Why it may surface late.** Spawning returns at once, before the subagent has finished its work, and the report reaches the coordinator in a later turn. A successful spawn therefore says nothing about whether the web tools can reach their targets.

**Where to check first.** Parallel research across sources is one of the best uses of a multiagent session, and it can lean heavily on web tools. Compare the domain lists of each specialist against the coordinator's before starting such a session.